"Model deprecations" is the Claude Platform documentation page that lists lifecycle status and retirement commitments for every Claude model. Claude Fable 5 shows what these two kinds of information look like: its status is Active (legacy), and its retirement will come no sooner than June 9, 2027. The page is located at https://platform.claude.com/docs/en/about-claude/model-deprecations.